# Reading the health of an MCP tunnel after a Helm install

An MCP tunnel in Claude Enterprise runs as a tunnel stack in your Kubernetes cluster. Each gateway pod includes a `tunnel-client` container, which authenticates to Anthropic with the tunnel's connect token, and an `mcp-proxy` container, the stack's proxy. The first check after installing the chart is whether Anthropic accepted that token.

Two commands answer the question. The first lists the gateway pods, and the second searches the tunnel client's log:

```bash
kubectl -n mcp-tunnel get pods -l app.kubernetes.io/component=gateway
kubectl -n mcp-tunnel logs -l app.kubernetes.io/component=gateway -c tunnel-client --prefix --tail=-1 |
  grep -E "relay authenticated|at capacity"
```

A `relay authenticated` line is the evidence that the connect token was accepted. A healthy install meets three conditions at once:

* Every pod reports `2/2` in the `READY` column.
* Your route names appear in the `relay authenticated` lines.
* The search returns no `at capacity` line.

Passing this check has a limited meaning. The log line covers the connect token, and it says nothing conclusive about the tunnel's domain or the server certificate. An install can show `relay authenticated` while either one is still wrong, and a real tool call through a connector is the only proof that both are correct.

That final test needs a person. Once the MCP server has a custom connector, a member of your organization opens their connector settings in claude.ai, finds the connector, and clicks **Connect** to sign in. The member then asks Claude to use one of that connector's tools, which sends an actual request through the tunnel to your server.